`"thinking.type.between_tools" is not supported for this model.` is the Claude API's 400 for sending `thinking: {type: "between_tools"}` to anything other than Claude Sonnet 5.5, the only model where this thinking-off mode works. On Claude Sonnet 5.5 itself, three more things return a 400: effort `xhigh` or `max` (use `high` or below, or enable thinking), a `display`, `budget_tokens` or `block_binding` field beside the type, and a per-message effort change.